One student's question in a language-tutoring app produced a strange failure last night. The developer wants support to look at that exact call, but his logs hold only a timestamp, and hundreds of calls happened in the same minute.

Claude API responses carry a `request-id` header for this purpose. Its value is a globally unique identifier for the request and looks like this:

```
request-id: req_018EeWyXxfu5pfWkrYcMdjWG
```

He should log the header with each call and quote it when contacting support about a specific request, which replaces guessing from timestamps.

If the tutoring app runs on Claude Platform on AWS, responses hold two identifiers. That platform adds an AWS request ID in the `x-amzn-requestid` header alongside the standard `request-id`, so his logging code can record both values.